# Pull request: stay on the fallback model after a fallback answer

**Context.** Our support agent uses Claude API message threads (beta, header `message-threads-2026-08-12`) with server-side fallback. When a response has a `fallback_message` entry in `usage.iterations`, a fallback model wrote it, and we send a new create request with the full conversation, including that response and the user's next message.

**Old behavior.** The create request kept `model`, `fallbacks` and the other parameters unchanged, matching the SDK thread helper. The API stores that thread only when the requested model answers, and another fallback answer forces the same step on the next turn. Sticky routing made this worse. For about an hour after a create request or an unthreaded request falls back, later create requests for the conversation that include `fallbacks` might skip the requested model entirely. None of those turns is stored, and every answered one restarts the hour, so some conversations were sent in full on every turn.

**New behavior.** The create request now:

- sets `model` to the `model` in the `fallback_message` entry,
- leaves `fallbacks` out,
- uses parameters that this model accepts,
- still carries the `server-side-fallback-2026-07-01` beta header.

The API stores this thread at once.

**Reviewer notes.**

1. Parameters are no longer copied from the first request. The fallback attempt might have run with different settings from the ones we sent, so the API might reject copied values.
2. The response to the create request goes through the same handler: `stop_reason` first (`"refusal"` and `"schema_enforcement_failed"`), then the `fallback_message` lookup. With no entry, we continue the new thread from its `id`.

**Trade-off.** The new thread stays on the fallback model, whereas the old approach allowed the requested model to answer again.